**Q: Aikido Security plugin, Claude Code: what's in a finding?**

Four things. Every finding that the Aikido Security plugin for Claude Code reports includes its title, its severity, its location and its line numbers. The title names the issue, the severity indicates how serious it is, and the location and line numbers point to where it sits in your code. Findings come from scans powered by the Aikido MCP (Model Context Protocol) server, which cover SAST (static application security testing) vulnerabilities, exposed secrets and Infrastructure-as-Code misconfigurations.